**Optional sections listed by cookbook-audit**

The cookbook-audit skill in Anthropic's claude-cookbooks repository audits Cookbook notebooks and, beyond its four numbered structural parts, lists seven optional sections that a notebook may contain:

1. How It Works
2. When to Use This
3. Limitations & Considerations
4. Troubleshooting
5. Variations
6. Performance Notes
7. Further Reading

The four numbered parts are Introduction, Prerequisites & Setup, Main Content, and Conclusion.